A passed count or total that disagrees with the Security posture page is not necessarily a counting bug. The page includes certain controls that the API omits, which can lower both computed numbers. In addition, each page load and each API call re-evaluates every control, so a setting changed in between, or a setting that only one of them managed to read, produces different results. These effects apply to counts built from the Security posture results endpoint of the Compliance API, `GET /v1/compliance/organizations/{organization_id}/security_posture`.